The team behind a crossword-construction helper on Claude Fable 5.1 has two jobs planned: first watch for places where the app alters earlier turns, then see what happens once that stops being tolerated. One beta header on the Claude API, `thinking-binding-controls-2026-08-01`, serves both.

Preserved thinking ties each `thinking` block to the system prompt, tools and messages that preceded it, and the API checks that match when the history comes back. With the header by itself, enforcement stays off and the model gets the same input as before. If the request draws no error, every block that failed the check shows up as a `thinking_mismatch_allowed` entry in the response's `input_transformations` array.

For the second job, keep the header and add the per-request opt-in to enforcement:

```json
"thinking": {"type": "adaptive", "block_binding": {"prefix_mismatch_behavior": "drop_block"}}
```